**Worked example: writing a release-notes skill for a Claude plugin**

Priya wants Claude to draft release notes the way her team does. She decides to put that knowledge in a skill, the part of a Claude plugin that teaches Claude a workflow: which steps come in which order, which defaults apply, and what a good result looks like.

She begins with `skill-creator`, a skill from Anthropic that is available in both claude.ai and Claude Code. It drafts the skill together with her as she explains the team's process, and then it runs the draft on test prompts so she can see how it behaves.

The result goes into her plugin as a `SKILL.md` file containing frontmatter and instructions. Skills can also include reference files and scripts, so she adds a reference file with two past release notes that she considers good models.

Her plugin exists only as a folder on her laptop at this point. She starts Claude Code, Anthropic's command-line coding tool, with `claude --plugin-dir` to load the plugin from that local folder. This lets her try its skills and commands before the plugin is in any repository, and she asks Claude for a set of notes to check the output.

Later she opens a Claude Code session and runs `/skill-doctor`. It shows two things for each installed skill: what the skill costs in context, and how often Claude has invoked it. With those figures she can judge whether her installed skills are used enough to justify the context they take.